**When is the feature-dev plugin actually worth using instead of just asking Claude Code to write the code?**

The README for the Feature Development Plugin (feature-dev), in Anthropic's `claude-plugins-official` repository, names four situations. It recommends the plugin for new features that touch multiple files, for features that require architectural decisions, for complex integrations with existing code, and for features whose requirements are somewhat unclear.

These cases match what the `/feature-dev` command does. It runs a 7-phase workflow that explores the codebase, asks clarifying questions, and designs an architecture before any implementation begins, then reviews the result for quality. A request such as this one is the README's own example of the full workflow:

```bash
/feature-dev Add rate limiting to API endpoints
```